**What exactly should my `navigate` code accept? Right now it's just `url.startswith("http")`.**

Replace the prefix test with a real URL parser. For Claude's browser use tool (`browser_toolset_20260801`), the handler works in this order: let the history keywords through, add `https://` when no scheme is present, parse, then allow only `http` and `https`.

| `url` value | Handling |
| --- | --- |
| `"back"`, `"forward"`, `"reload"` | Run the history action. |
| `example.com` | Load it as `https://example.com`. |
| `http://example.com` | Load it. |
| `javascript:`, `file:`, `data:`, `chrome:`, or another scheme | Return an error result. |

Your handler has to do this job because the Claude API applies no filter to the URLs Claude opens and therefore can't turn one away on your behalf.